Someone who wants to read the chip in a passport or ID card with an iPhone has two questions: where in the document the chip sits, and how to read it with the phone. The Claude marketplace lists a plugin that covers both. Its name is Superpass, and its listing page on claude.com carries an "Add to Claude" link.